The **Session** and **Events** tabs are two of the five tabs in the Inspector, the side panel of the Console session viewer for Claude Managed Agents (Developers and Admins only). **Session** presents details, metadata and a chart of cumulative cost against the budget. **Events** lists raw events in server order with the JSON of each, and adds a **Deltas** view for messages that streamed while the page was open.